**The half-finished reply that never clears**

When a customer presses the stop button in Andrej's recipe assistant, half a sentence stays on screen with a blinking cursor. His code removes the draft only when the finished message arrives.

The assistant uses Managed Agents on Amazon Bedrock (beta Claude API) and requests previews through the `event_deltas[]` query parameter of the Stream Events endpoint, `GET /anthropic/v1/sessions/{session_id}/events/stream`. These streaming deltas arrive ahead of the event they preview, and a final event is not guaranteed. A model request that ends early, through an error or an interrupt, produces none. Its terminal `span.model_request_end` closes the preview instead.

Andrej should end the draft on either signal: the final event or `span.model_request_end`. Because deltas are best-effort, he should also replace the stitched-together fragments with the final event whenever one is produced, since it carries the complete content.